**Older SSH methods deprecated in the Code tab**

`diffie-hellman-*` key exchanges and DSA keys were among the older SSH methods that Claude Desktop v19.39161.1 (2026-12-17) deprecated for the Code tab. The notice gave two dates. From January 4, 2027, Claude might not connect to hosts that offer only `diffie-hellman-*` exchanges or that need a DSA key. From February 1, 2027, the app's built-in SSH client, which some Windows computers use, might drop `ecdh-sha2-nistp256` and `curve25519-sha256`.